**Q: How do I check my plugin hint code works without starting a Claude Code session?**

Run your CLI twice in an ordinary terminal, once with the variable and once without. Here `example-cli` stands for your own command:

```shell
CLAUDECODE=1 example-cli
example-cli
```

The first run imitates the environment that Claude Code gives its commands, and the `<claude-code-hint />` line recommending your official-marketplace plugin should appear on stderr. The second run should print nothing extra. Make sure `CLAUDECODE` really is unset for the second run, because IDE extensions set it in their integrated terminals. This test covers only the emitter. Whether a user sees the install prompt depends on further checks that Claude Code makes, such as the session being an interactive terminal session.